**Will watermarking make Claude's writing worse?**

*So our editor heard that Claude marks its output as AI-generated, and she's convinced it means awkward phrasing and sentences that say something slightly different from what they should. We publish long articles drafted through the Claude API, so I promised I'd ask. Should we plan an extra editing pass to undo the damage?*

There is no damage of that kind to undo. Anthropic's text watermark, which is carried by text that supported Claude models generate, leaves three properties of the output unchanged: its meaning, its quality and its readability. A watermarked article draft says the same thing, is of the same quality and is as easy to read, so the watermark gives you no reason to add an editing pass.